**Finding the telemetry destinations that cover certain workspaces**

Suppose you care about a few workspaces and want to know which telemetry destinations apply to them. The Claude API can do the filtering: give it up to 100 workspace IDs (they start with `wrkspc_`), and it returns each destination that covers one or more of them. Send the IDs to List Telemetry Destinations (`GET /v1/organizations/telemetry_destinations`) under the query parameter name `workspace_ids[]`, brackets included.

```bash
curl -G https://api.anthropic.com/v1/organizations/telemetry_destinations \
    --data-urlencode "workspace_ids[]=$FIRST_WORKSPACE_ID" \
    --data-urlencode "workspace_ids[]=$SECOND_WORKSPACE_ID" \
    -H "Authorization: Bearer $ANTHROPIC_API_KEY"
```